**We already have code that builds event payloads for the send-events endpoint. Can the same builder feed session creation, or is that a looser path?**

Reuse it. For a Claude Managed Agents session, passing events in `initial_events` works exactly as if you had posted them to the send-events endpoint right after creating the session, and the content rules for each event are identical. The platform goes through the list in order, and every event is validated, assigned an ID by the server and persisted before the create response returns.

The difference lies in which event types qualify: a session's `initial_events` takes only `user.message` and `user.define_outcome`, up to 50 events. Have your builder emit just those two types for the create call.